**We use Claude Platform on AWS and our storage doesn't have an `estrg_` ID. What's the exact format I should be passing around?**

Through Claude Platform on AWS, an External Storage whose `provider_config.type` is `aws` is identified by its bucket ARN, written like this:

```
arn:<partition>:s3:::<bucket_name>
```

Replace `<bucket_name>` with the name of the bucket, and `<partition>` with the partition of the region the bucket is in. That string is the storage's ID, so it's the value you supply as `external_storage_id` when you call the beta Delete External Storage endpoint, `DELETE /v1/organizations/external_storage/{external_storage_id}`. Outside this case, External Storage IDs start with `estrg_`, which is why the missing prefix on your side is expected.